Microsoft Foundry carries the same listed support for citations as the first-party Claude API. On both platforms the entry reads Messages API, status Available, all models. Citations are the Claude feature that returns exact passages from supplied documents alongside the claims they support, which lets a developer verify answers and surface sources to users. Reaching Claude through Foundry does not narrow the listed model coverage for the feature.